**Q: We already have MCP authorization working. Our server now has to call GitHub's API on the user's behalf. Doesn't the authorization spec cover that too, or can we just pass the client's token along?**

Neither works. As the Model Context Protocol proposal SEP-1036 (2025-07-22) explains, the MCP authorization specification covers only client-to-server authorization. It does not cover your server's authorization to a third party such as GitHub. Passing the token along is also ruled out, because the MCP Security Best Practices document explicitly forbids token passthrough.

A server that calls third-party APIs for a user therefore needs a secure mechanism for external OAuth flows. SEP-1036 supplies one with URL mode elicitation, in which the server directs the user to a URL in their browser and the flow bypasses the MCP client. For authoritative requirements, consult the current MCP specification, since SEP-1036 is a historical record.